A replayed request that shows `temperature` at 1, no `top_p` or `top_k`, `tool_choice` of `none`, a capped `max_tokens` and streaming off (unless streaming was asked for) still gives a valid reading of the Claude API's preserved-thinking check, which matches replayed reasoning to its conversation. The same holds when an absent, `disabled`, `enabled` or `between_tools` thinking setting was turned into `adaptive`. These adjustments leave the verdict untouched, and each is printed by the tool that applies them, the preserved-thinking migration probe.